**Q: Allowed hostname in srt, but every IP it resolves to is off limits. What error does the client see?**

When no address survives the resolved-address check, which filters an allowed hostname's addresses before dialing, Anthropic Sandbox Runtime (srt) refuses the connection like any other policy denial. HTTP and CONNECT clients get `403` with `X-Proxy-Error: blocked-by-sandbox-runtime` and the reason in the body; a CONNECT also gets it as the status phrase. SOCKS clients get "connection not allowed by ruleset".

The violation store records a line such as:

```
deny network-outbound host:port (resolved to a loopback address)
```

That line names the class of address, such as loopback, link-local or cloud metadata. The address itself is carried only by the debug log.